A data engineer is writing a script that pulls a list of conversations from Anthropic's Compliance API into a table. He notices that two rows carry the same time value and wonders whether their order is arbitrary, and whether the newest or the oldest entries come first.

The call he is using is List chats:

```
GET /v1/compliance/apps/chats
```

It returns chat metadata and supports filtering, so that a compliance review can be targeted at particular chats. The ordering is defined. Results are sorted chronologically with time ascending, which puts earlier entries before later ones, and the value used for sorting is the `order_by` key. When two chats tie on that key, the tie is broken by id. His two rows with matching times are therefore ordered by their ids. The message history of a chat comes from a separate endpoint, `GET /v1/compliance/apps/chats/{claude_chat_id}/messages`.